Reading data from an external tool is sometimes only part of a job, because a team may also want Claude to do something in that tool. Claude has a category of connectors, meaning integrations with outside tools, for this case. They are named Interactive Connectors, and a Claude Enterprise administrator looks to them when the requirement is action in the external tool rather than reading alone.